**Switch to user view** is a link in the page footer of the Claude for Government organization admin portal, and it takes the person from the admin portal to the user view. The footer can hold a second link, **Switch to tenant view**, which is offered in addition to people who are also tenant administrators.